**Q: My `claude agents` screen mixes sessions from several repos. Can I see only one project's sessions?**

Yes, pass the `--cwd` flag to `claude agents`. Claude Code v2.1.141 added that flag, and it scopes the session list in agent view to one project.

Agent view is the Claude Code screen for your background sessions, which are full conversations that keep running without a terminal attached. It first shipped in v2.1.139, two version numbers before `--cwd` arrived, so you need v2.1.141 or later to narrow the list this way. Agent view is in research preview, and its interface may change.